Before rewriting a shared set of instructions for Claude, an operations lead at a marketing agency wants to see where in Slack that set is in use.

In Claude Tag, instructions belong to a Bundle, and a Bundle is attached to Slack channels or Slack workspaces. The attachments are represented by Bundle Targets, and List Bundle Targets in the beta Organization API returns them:

```
GET /v1/organizations/claude_tag/bundles/{bundle_id}/targets
```

The channels and workspaces come back newest first by `created_at`, so the latest attachments are at the top.

The list has a limit that she should keep in mind. Only channels and workspaces that the organization owns appear in it. If the Bundle is attached to anything else, it has no Bundle Target for that attachment, so the list may not show every place where the Bundle is attached.